**Q: If I follow Anthropic's `build-mcp-server` skill for a remote server, am I locked into Cloudflare?**

You aren't. The skill, part of the mcp-server-dev plugin, offers two routes for a remote Model Context Protocol (MCP) server. Cloudflare Workers is the one it names as the fastest deploy, going from zero to a live URL in two commands. The other is a portable Node/Python scaffold that uses Express or FastMCP and runs on any host. Each route has its own reference file in the skill:

```
references/deploy-cloudflare-workers.md
references/remote-http-scaffold.md
```

The first file covers Cloudflare Workers and the second covers the portable scaffold.